**Decision guide: what follows a Gmail contract search**

The contract-review skill in Anthropic's Small Business plugin searches recent Gmail messages for contract attachments through the Gmail MCP connector. What the skill tells Claude to do next depends on the state of the connection and on what the search returns.

**If several emails match:** Claude is to show the user a short list of the candidates. Each entry carries three details, which are the subject, the sender and the date.

**If a candidate has turned up but nothing has been downloaded yet:** the skill tells Claude to ask the user to confirm which email is the right one. The confirmation comes before the download.

**If the user has confirmed an email:** Claude is to call the connector's `get_thread` tool, which fetches the full thread. It then finds the attachment in that thread and reads it.

**If no matching attachment is found:** the skill supplies a fallback message that reports the empty result and asks the user for the document:

```
"I didn't find a recent contract attachment in Gmail — can you forward it or attach the file directly?"
```

**If Gmail is not connected:** the same fallback applies. The skill's reference file, gmail-fetch.md, names both conditions together, so a missing connection and an empty search lead to the same wording. In either case the user is offered two ways to supply the contract, by forwarding it or by attaching the file directly.